Server-side threshold compaction and context editing never count as edits under the Claude API preserved-thinking check, because the check compares the conversation as the client sent it. On models such as Claude Fable 5.1, the same holds for a retry, a regenerate, a rewind, a restored checkpoint, a branch, and editing then resubmitting the latest turn. A model switch is also not a prefix edit; a separate model check decides whether the current model can read a `thinking` block. None of these needs a fix.